**Q: New to this. What would I actually type to use Lena by Extuitive?**

You type plain requests in the conversation. Lena's listing in the Claude marketplace offers sample prompts, including these four:

- "Build a prospecting campaign with these three creatives."
- "Pause the ad sets with CPA above $40."
- "Which hooks drove the lowest CPA in the last 30 days?"
- "Find every video where the product appears in the first 3 seconds."

The first builds a Meta campaign, and the second changes existing ad sets based on CPA, the cost per acquisition or action. The third ties video hooks to performance, and the fourth searches the creative library by what a video shows.